For a summer review, a program manager requested connector usage from mid-June to mid-August 2026 and found both credential-type columns blank on every row. The start date is the cause. In date-range rollup mode (`starting_date`/`ending_date`), the Claude API's Get Connector Usage endpoint reports every managed-auth field as null when the range starts before 2026-07-01, and it never gives a partial-window value. He can move the start forward:

```
GET /v1/organizations/analytics/connectors?starting_date=2026-07-01&ending_date=2026-08-16
```

When the whole window starts on or after 2026-07-01, `managed_auth_distinct_user_count` (organization-managed credentials) and `individual_auth_distinct_user_count` (users' own credentials) are computed exactly over the window, as distinct users with at least one qualifying day. The daily rules apply to the window instead: null rather than 0 when no auth activity was observed and attributed, and credential-provisioning (mint) events never count on `product` cuts. The endpoint needs a Claude Enterprise plan and a `read:analytics` key.